**When I close Claude Code and resume the next day, how does it still have the whole conversation? Is it saved somewhere I can find?**

Yes. Claude Code stores each session's conversation as a file called the transcript. By default it lives at:

```
~/.claude/projects/<project>/<session-id>.jsonl
```

On resume, Claude Code reads that file back in, and this is what lets a conversation carry on after its session has ended. Keep two similar names apart: the transcript is the stored record on disk, while the transcript viewer is the on-screen view of that same conversation.